# Briefing: the Video SDK Windows 5-Minute Preflight Runbook

**What it is.** The Video SDK Windows 5-Minute Preflight Runbook is a checklist for developers working on a Zoom Video SDK integration on Windows. It is meant to be used before deep debugging begins.

**Where it lives.** The runbook is the file `partner-built/zoom-plugin/skills/video-sdk/windows/RUNBOOK.md` in Anthropic's GitHub repository anthropics/knowledge-work-plugins. It belongs to the partner-built Zoom plugin, a Claude plugin for planning, building and debugging Zoom integrations.

**Its standing within the skill.** The entrypoint of the Video SDK Windows skill is `SKILL.md`. The runbook describes itself as an operational convention, which is recommended but is not a required skill file.

**How it is organized.** Eight numbered parts run in this order:

1. Confirm integration surface
2. Confirm required credentials
3. Confirm lifecycle order
4. Confirm event/state handling
5. Confirm cleanup and upgrade posture
6. Quick probes
7. Fast decision tree
8. Source checkpoints

The first five parts are things to confirm about the app. Part 6 lists short tests, part 7 maps symptoms to likely causes, and part 8 points to official docs and to raw docs in the repo.

**A standing warning.** SDK and API names can drift by version. For that reason the runbook tells developers to validate current names against the docs or raw docs before release. The official docs it lists are https://developers.zoom.us/docs/video-sdk/windows/ and https://marketplacefront.zoom.us/sdk/custom/windows/.